The recommended Python pattern for prompt caching of tool schemas in the Claude API copies the tools list and its last tool before adding `cache_control`. Here `tools` is the list of tool definitions and `params` holds the request parameters:

```python
if tools:
    tools_clone = tools.copy()
    last_tool = tools_clone[-1].copy()
    last_tool["cache_control"] = {"type": "ephemeral"}
    tools_clone[-1] = last_tool
    params["tools"] = tools_clone
```

Setting `tools[-1]["cache_control"]` directly also works. The copies, however, leave the original definitions unmodified and prevent issues if the tools are reordered later.